**`tool_use_id` in `claude_code.tool_decision`**

`tool_use_id` is an attribute of `claude_code.tool_decision`, the OpenTelemetry (OTel) event that Claude Code logs when it makes a tool permission decision. It uniquely identifies one tool invocation. The value is the same `tool_use_id` that Claude Code passes to hooks, so an OTel event can be correlated with whatever data a hook captured for that invocation.